**What a session update does to `agent.tools` and `agent.mcp_servers`**

A session's `agent.tools` and `agent.mcp_servers` hold the tools and MCP servers that the agent uses in that one Claude Managed Agents session (beta). Writing new values to them reconfigures the session after it has started, and no new agent version is needed. The change is local to the session, so the underlying agent keeps its saved configuration. Two conditions apply before the update is accepted: the session's status has to be `idle`, and it can have no open workflow run, whether that run is executing or paused.